Cut lists in a woodworking app are short: a dozen lines telling a hobbyist how to saw boards with little waste. The developer measured typical lists and set `max_tokens` just above that length. Simple shelves come out fine, but lists for complicated cabinets stop halfway.

On the Claude API, `max_tokens` is one limit shared by Claude's thinking and its answer text. A cabinet with many parts is a hard request, and once Claude thinks about such a request, a limit that fits the answer alone is often too small.

The response reveals this through its stop reason. When `stop_reason` is `max_tokens`, thinking and text together reached the limit before the answer was done. The developer should therefore size the limit for the reasoning plus the cut list, not for the visible list alone.